VAT returns and Corporation Tax estimates correspond to the tool names `get_vat_return` and `get_ct_estimate`, while invoices have two tools, `invoice_lookup` and `list_invoices`. Aged debt is matched by `list_aged_payables` and `list_aged_receivables`. The remaining ledger tools are `list_assets`, `list_journals`, `list_wages_journals` and `get_xero_bank_balances`, with live bank balances available for clients connected to Xero. Claude gets these tools from the Dext connector for accounting and bookkeeping firms.